**Q: My habit for reclaiming Docker space is pruning volumes. Fine to do that on a Compose stack running self-hosted Claude Managed Agents?**

Avoid pruning here, because it can delete the files of live sessions. If the disk is low but not yet full, use the built-in cleanup:

1. Copy the files that you need from sessions that are finished or past the idle limit.
2. Archive finished sessions from your API client.
3. Export `COMPOSE_PROJECT_NAME` if your stack has a custom project name.
4. From the directory that holds `docker-compose.yml`, run:

```bash
docker compose exec sandbox cma-clean-workspaces now
```

The command removes the volumes of sessions that are archived or past the idle limit, and their files are permanently deleted. A disk that's already full needs the full-disk recovery steps instead.